**Q: What does the `ant` CLI do when `ANTHROPIC_PROFILE` names a profile that isn't there? Two machines here act differently.**

Compare their versions of `ant`, Anthropic's command-line tool for the Claude API. From `ant` 2.17.0, naming a nonexistent profile (a saved login) in `ANTHROPIC_PROFILE` is an error, unless `ANTHROPIC_API_KEY` or `ANTHROPIC_AUTH_TOKEN` is set.

Versions before 2.17.0 skip the missing profile without printing a note, and they don't try the active profile in its place. If there is also no key, token, Workload Identity Federation setting or platform setting, the request goes out with no credential at all.

On either version, `ant profile list` shows which names exist, and `ant auth login --profile <name>` creates a missing one.